**Q: I list models from Java to build a picker in my app. Can the Anthropic Java SDK tell me a model's lifecycle stage, or whether it supports web search?**

A: Version 2.69.0 of the Anthropic Java SDK, released on 2026-10-07, extended model information in exactly those areas. The `/v1/models` endpoint gained lifecycle stage fields and a filter, and model objects gained a `line` field.

Model capabilities grew too. Web search support and code execution support were added to them, and `disabled` joined the thinking types that they list. Use 2.69.0 or later if your picker depends on any of these fields.